**Where to edit identity provider groups and custom roles in Claude Enterprise**

Two kinds of edit in a Claude Enterprise (claude.ai) organization have to be made outside the Admin API. Changing a custom role is done in claude.ai organization settings, since the API offers read access to custom roles and nothing more. Renaming a group that the identity provider provisioned, or changing who is in it, belongs to the identity provider, which owns both properties. Code can recognize such a group by its field value `source_type: "scim"`.